**`access_denied` has more than one cause**

`access_denied` is a value of the `error` parameter that `auth.claude.com` can put on a Sign in with Claude (beta) callback. It appears when a user declines the app, and it also appears when a user can't approve the request. This Python check runs after the `state` and `iss` checks, with `params` holding the callback's query parameters:

```python
if "error" in params:  # for example access_denied
    raise PermissionError(params["error"])
```

Any `error` means that the app stops and tells the user the sign-in didn't complete, without claiming that they declined.